**One routine for custom tools and permission checks**

A client for Claude Managed Agents (beta) needs a single routine for both tool-related pauses: calls to a custom tool, which you run yourself, and calls that a permission policy holds for confirmation. First the session emits the call, typed `agent.custom_tool_use`, `agent.tool_use` or `agent.mcp_tool_use`. You then answer it, and the session moves on once no blocking call remains unresolved. The field that tells you how to answer is `evaluated_permission` (`evaluatedPermission` in Java and PHP, `EvaluatedPermission` in C# and Go).